**Desktop features that work in a WSL session**

A WSL session in Claude Code Desktop runs a Code tab session inside a WSL 2 distribution on Windows, and these Desktop features work in it:

* parallel sessions
* side chats
* visual diff review
* branch and pull request status
* worktrees

Each of them is backed by the git and the toolchain installed inside the distribution.